Spreading calls across the Activity Feed, the directory endpoints, and the chat endpoints does not buy extra throughput, because they all draw on the same allowance. That allowance is the Compliance API rate limit: 600 requests per minute across every `/v1/compliance/*` endpoint combined. In a Claude Enterprise tenant the count belongs to the parent organization. For a Claude Console organization without a parent, known as standalone, the same limit applies per organization. Calls for remote session transcripts face an additional budget as well.